An interior design app opens each project with a long consultation on Claude Opus 5.5, then moves follow-up questions about paint and furniture to Claude Sonnet 5.5. To preserve the rationale behind the layout, the developer inserts a hand-built recap at the handoff.

The recap was needed because Claude Sonnet 5.5 can't read thinking blocks, the response blocks containing a model's reasoning, from Claude Opus 5.5 or Claude Opus 5. Claude Sonnet 5.6 can read both. Pointing the follow-up stage at `claude-sonnet-5-6` and sending the thinking blocks back in the history lets the conversation keep its reasoning. Projects already in progress on Claude Sonnet 5.5 keep theirs too when they move to Claude Sonnet 5.6.

One upgrade would break this: if the consultation stage moves to Claude Opus 5.6, its reasoning doesn't carry over to Claude Sonnet 5.6.